**Computer use error result: flag plus short message**

An error result for Claude Platform's computer use toolset (`computer_toolset_20260801`) is an ordinary `tool_result` with `is_error: true` and a brief `content` string that states the problem. It keeps `"toolset_name": "computer"` like any other member result. The structure stays identical across three situations:

- The screen can't be captured for a screenshot.
- Requested coordinates fall outside the display bounds.
- An action fails to run.

Only the message changes, and it should say what went wrong in that particular case.